**What gets installed with the PaidSync.ai LinkedIn plugin?**

The LinkedIn Ads Skills by PaidSync.ai plugin in the Claude marketplace includes one connector and six skills. The connector is named Paidsync and connects to `mcp.paidsync.ai`. The six skills are:

- `linkedin-account-audit`
- `linkedin-campaign-build`
- `linkedin-conversion-tracking-check`
- `linkedin-lead-gen-forms`
- `linkedin-results-recap`
- `linkedin-wasted-spend`

All six deal with LinkedIn advertising in Campaign Manager. The connector is what lets them work live, as an alternative to working from your Campaign Manager exports.